A white-label cooking-safety chatbot is sold to appliance brands, and each brand picks the cloud it runs on. The vendor's architect needs to know where SDK-level retries of declined Claude requests are available before promising them in a proposal.

Client-side refusal fallback, the SDK middleware that resends a refused request to a backup model, is offered in beta on each of these:

- Claude API
- Amazon Bedrock
- Amazon Bedrock (bedrock-runtime)
- Claude Platform on AWS
- Claude Models on Google Cloud, both Anthropic managed and Google managed
- Microsoft Foundry

The proposal should state the beta status for every platform. One language gap also belongs in it: the PHP clients for Amazon Bedrock (`bedrock-mantle`) and Microsoft Foundry have no beta namespace, so the retry is written by hand there.